The Pareto frontier, as charted in the Claude Cookbook notebook "Cost Optimization on the Claude API" (August 9, 2026), marks the best mean pass rate available at or below any given cost. The chart places each agent configuration by cost per 10,000 claims and by mean pass count across its trials. Under the frontier lies the shaded dominated region, where a configuration costs more than some frontier configuration and does not score higher than it.